A developer building a sports-statistics dashboard copies a sample project in which Claude's replies are held to a schema: the tool definitions carry `strict: true`, and the request sets `output_config.format`. His organization is set up with customer-managed encryption keys (CMEK), and he plans to run Claude Fable 5.2.

Those two settings are the two forms of structured outputs: strict tool use and JSON outputs. In an organization with CMEK, neither form is available for Claude Fable 5.2 or Claude Mythos 5.2. The same limitation applies to Claude Fable 5.1.

He removes `strict: true` from the tools and `output_config.format` from the request. The schema check then moves into his own code, which parses each reply and validates the fields before any numbers reach the dashboard.